Three kinds of sessions need their volumes copied while a self-hosted Claude Managed Agents stack on Docker Compose is still rolled back to 0.16.x or earlier: archived sessions, deleted sessions, and sessions lost when a database backup was restored. Their volumes sit on disk for now, but they will be removed even with idle cleanup disabled through `CMA_SANDBOX_WORKSPACE_KEEP=0`. The event that deletes them is the next upgrade.